Interviews and observation answer "what" and "why", while surveys and analytics answer "how much" and "how many". A researcher can chain the two kinds of method: generate hypotheses with qualitative work, test them at scale with quantitative work, then go back to qualitative methods for a deep-dive when the numbers show something unexpected. This three-step sequence is the qual-quant feedback loop laid out in synthesize-research, a skill in the product-management plugin that Anthropic publishes in its knowledge-work-plugins repository on GitHub.